The federation issuer object that the Claude API's beta Create Federation Issuer endpoint (`POST /v1/organizations/federation_issuers`) returns with HTTP 200 records an OIDC issuer trusted for workload identity federation. It has fifteen fields. `id`, `type` and `name` identify the issuer. `issuer_url`, `jwks`, `check_jti` and `max_jwt_lifetime_seconds` hold its verification settings. `poll_status` and `jwks_polling_disabled_at` describe Anthropic's polling of its signing keys. `created_at`, `created_by_actor_id`, `updated_at`, `updated_by_actor_id`, `archived_at` and `archived_by_actor_id` record when it changed and which actor changed it.